The proxy rule for tenant restrictions, which injects the `Anthropic-Allowed-Tenant-Ids` allowlist header, should be applied to requests for the Claude for Government domains provided to the agency during onboarding. It should also cover the agency's own custom domain, if there is one. Claude for Government is served over HTTPS, so the appliance must perform TLS inspection for these hosts in order to add the header to the encrypted request.